The 8D reference of the root-cause-capa skill in Claude for Manufacturing warns about one mistake in an 8D, the eight-discipline report that many customers contractually require. In its words, "Proposing the same action that already failed once is the single most predictable way for this document to be rejected." The warning comes with the guidance on D7, the step for preventing recurrence, which must address why an earlier fix did not hold whenever the recurrence check found a failed prior CAPA (corrective and preventive action).